Scott Burns, President and CEO of Montgomery County Food Bank, said in Anthropic's case study that Claude's largest effect so far was work his team would not have attempted before. One example was benchmarking against peer food banks using Form 990 filings, the financial statements that nonprofits publish. That comparison would otherwise have required a consulting firm. "We're doing things we wouldn't have done but for Claude," Burns said.